Priya maintains a logistics company's backend on GitLab. Whenever she wants AI help with a chore, she copies files into a chat window, pastes the answers back and pushes them herself. She would like that work to happen inside her pipeline and arrive as something her team can review.

Claude Code for GitLab CI/CD does this. The integration runs Claude Code's AI tasks in isolated GitLab CI/CD jobs and commits the results back through merge requests (MRs). To start, Priya adds one Claude job to `.gitlab-ci.yml` and stores her `ANTHROPIC_API_KEY` as a masked CI/CD variable.

The integration is currently in beta, so its features and functionality may change as it is refined. Priya should allow for that when she builds team processes around it.